Before a pilot at a game studio, Jun lists what he must decide: whether staff can connect their own tools, whether the coding area shows, and which folders and outside hosts are reachable.

Claude Desktop's baseline managed configuration, listed under v1.3036.0 (2026-04-16), included MDM keys for each point. Two were booleans: `isLocalDevMcpEnabled` allows user-added MCP servers, and `isClaudeCodeForDesktopEnabled` allows the Claude Code tab. Four were arrays: `managedMcpServers` for managed MCP servers, `disabledBuiltinTools` for disabled built-in tools, `allowedWorkspaceFolders` for allowed workspace folders, and `coworkEgressAllowedHosts` for allowed egress (outbound) hosts.

Jun deploys them by plist or registry. One later change matters if he sets `isLocalDevMcpEnabled` to `false`. In v20.24353.0 (2027-01-05), local MCP servers of plugins that an administrator requires or installs for all users began starting in Code sessions under `false`, unless `allowedPluginMcpServers` is set.